One settings file is sometimes read by a mix of Claude Code versions, and the key you choose for the built-in `AGENTS.md` plugin decides which of them honor your **Project instructions** value. From v2.1.285 on, both plugin IDs work in `pluginConfigs`. Before v2.1.285, an entry keyed `cc-plugin-agents-md@builtin` was ignored, because the plugin went by a different ID then. The key that suits both older and newer versions is `agents-md@builtin`.